Claude Duet, Anthropic's proactive agent, was given its own start date on Team plans. Anthropic's announcement of December 10, 2026 said it turns on for Team plans on December 17, 2026. Owners of a Team plan have two other options: they can turn it on sooner, or they can keep it off.